**When a Sign in with Claude link ends**

Sign in with Claude is a beta service on Claude Platform that lets people sign in to an app with their Claude account. If a user approves offline access, which lets the app keep its access, Anthropic creates a sign-in connection. This is the record of a lasting link between the app and the user's account, and it allows the app to get new ID tokens with a refresh token instead of another sign-in.

The user can end that link without visiting the app. On claude.ai, they open **Settings > Account**, find the list called **External apps you signed in to with Claude**, and unlink the app there. The refresh token stops working at once. The access token stops working within a few minutes, and an ID token stays valid until it expires, 10 minutes after issue.

Anthropic sends the app no notification when a connection ends. The app sees the effect the next time it tries to refresh, when the request fails with the error `invalid_grant`. An unlink on claude.ai is one of the possible causes of that error.

The correct response to `invalid_grant` on a refresh has two parts. The app treats the user as signed out, and it sends them to sign in again with offline access. An unlink can't be undone, so a user who wants the link back has to sign in and approve offline access again, and that sign-in creates a new connection.